Counting one turn's tokens and pricing them leaves out how a conversation's history grows over many turns. A Claude API cost baseline estimated that way can look reasonable on its own and still disagree with what the organization is charged. Comparing it with any known monthly bill exposes the gap, which is why that comparison is recommended for every estimated baseline where a bill exists. A mismatch most often traces back to multi-turn history growth that the single-turn estimate omitted.